**Mandatory confirmations in tres-wallets-upload**

The tres-wallets-upload skill, part of the TRES Finance plugin for Claude Code, requires two yes/no confirmations from the user before exchange credentials are accepted. Claude asks: "Do you confirm the API key has **read-only permissions**? (yes/no)" and "Do you agree to the **Tres Finance Terms of Service**? (yes/no)". The skill tells Claude to proceed only once both have been confirmed.